**I'm auditing skills ahead of our self-hosted Claude Managed Agents 0.20.0 upgrade. What should the audit cover?**

Cover two things. First, compare skill names across each agent and its subagents. Version 0.20.0 made names unique within that group: if two different skills share the same `name`, you can't create a session. Rename one of them or remove it.

Second, look at the Git repositories that your sessions use. Version 0.20.0 began telling agents to follow the skills in a repository's `.claude/skills` directory, so whoever can commit to that repository can add instructions your agents are told to follow. Check the commit permissions on each of those repositories before you upgrade.